**Migration note: revisiting cache settings when moving from Claude Opus 5.5 to Claude Fable 5.1**

A support product on the Claude API has three request paths that share long prefixes, and each path sits idle for about 20 minutes between requests. On Claude Opus 5.5, all three used the 1-hour prompt cache TTL. That was sound, because a start-to-start gap of 5-60 minutes is the only range in which the 2× write price pays off.

**What changes.** A cache read costs 0.05x the base input price on Claude Opus 5.5, the same multiplier as on Claude Opus 5.6, Claude Sonnet 5.6 and Claude Sonnet 5.5. On Claude Fable 5.1, Claude Fable 5.2 and their Mythos counterparts it costs 0.025x, and on other models 0.1x. Reads that cheap favor a keep-alive, which re-sends the last request with `max_tokens: 0` shortly before a 5-minute entry expires. This usually beats the 1-hour write unless pauses regularly approach an hour.

| Path | Request shape | Setting on Claude Fable 5.1 |
|---|---|---|
| Live chat | Plain messages | 5-minute TTL with a keep-alive, `stream` off |
| Ticket tagging | Structured outputs (`output_config.format`) | 1-hour TTL |
| Bulk summaries | Message Batches | 1-hour TTL |

The last two paths keep their existing marker, since neither shape can become a `max_tokens: 0` request:

```json
"cache_control": {"type": "ephemeral", "ttl": "1h"}
```

**What needs no keep-alive logic.** Forced `tool_choice` and `thinking.type: "enabled"` are also rejected combinations with `max_tokens: 0`. On Claude Fable 5.1, Claude Fable 5.2 and the Mythos counterparts, both settings return 400 errors on their own, so a working request never carries them into a keep-alive.